When a fishing charter company revises its price list, the old version is still among the files uploaded to Claude Platform, and a staff member has already picked it by mistake for an agent run. The developer of the booking back office wants a "remove" button that takes the outdated file away.

The Files API, which manages files used as session resources in Claude Managed Agents, includes a Delete operation. The HTTP request is `DELETE /v1/files/{id}`. In the TypeScript SDK, the beta method takes the file's ID:

```ts
await client.beta.files.delete(id);
```

The button's confirmation step can call `client.beta.files.retrieveMetadata(id)` first, which uses the same path with `GET`. To find candidates for removal, `GET /v1/files` without `scope_id` returns all files uploaded to the account. With `scope_id`, the list narrows to what one session wrote to `/mnt/session/outputs/`.